**Design note: sizing and monitoring caps for multi-thread Managed Agents sessions**

*Scope.* Our service runs Claude Managed Agents sessions (beta header `managed-agents-2026-04-01`) in which an agent hands work to subagents. Each session is created with a `budget`, whose `max_list_cost` field is the spend cap.

*What the cap measures.* The budget counts model token cost at public list price, summed over all threads in the session. Subagent threads are included in that total, so the figure we pick has to cover the whole session. A negotiated discount does not change the count. The cap therefore fires at or before the actual charge, and we can check the platform's number ourselves using `session.usage` and the public rate card.

*Headroom.* Enforcement happens between model requests. Whichever request crosses the line runs to completion, and only then does the session pause, so `list_cost` may finish a little above `max_list_cost`, as with $0.12 recorded against a $0.10 cap. We size each cap with that one-request margin in mind.

*Monitoring.* We log the `session.usage` event, which the stream sends each time a session settles into idle. It provides cumulative token counts along with `ev.usage.list_cost` and `ev.budget.max_list_cost`, which spares us a separate `sessions.retrieve` call after each turn.

*Adjustments.* Because our sessions start with a budget, operators can raise, lower or remove the cap through `sessions.update`, which takes the same budget shape as creation. Our tooling must handle one rejection: setting the cap at or below the list cost already consumed returns a 400.